More than one event can travel to a Claude Managed Agents session in the same request, for instance a tool result event with a `system.message` (added system-level context) placed after it. Over HTTP, that request is `POST /v1/sessions/{id}/events`. In Python, the events go into a list named `events`, and the session ID is passed first. The beta SDK method that accepts them is `client.beta.sessions.events.send`, shown here with a one-item list:

```python
client.beta.sessions.events.send(
    session.id,
    events=[
        {
            "type": "system.message",
            "content": [{"type": "text", "text": "Keep replies under five sentences."}],
        },
    ],
)
```